The multiple-matches error belongs to `str_replace`, the command with which the Claude API's text editor tool (`str_replace_based_edit_tool`) substitutes `new_str` for `old_str`. It applies when the old text is found at more than one location in the file. Your application returns it as a `tool_result` marked `"is_error": true`, and the sample message below states the count and asks for more context.

```json
{
  "role": "user",
  "content": [
    {
      "type": "tool_result",
      "tool_use_id": "toolu_01A09q90qw90lq917835lq9",
      "content": "Error: Found 3 matches for replacement text. Please provide more context to make a unique match.",
      "is_error": true
    }
  ]
}
```